Step two of fallback credit recovery (Claude Platform beta, `fallback-credit-2026-07-01`) runs when the Claude API rejects the continuation, the retry that appended the refused partial response, with a 400 error. It sends the fallback model the original messages, unchanged, together with the same `fallback_credit_token`. The partial assistant response is gone, but the credit can still be redeemed. The Python lines below queue the two token retries in order, with `continuation` as the helper that wraps the partial content in an assistant message:

```python
attempts.append(([*messages, continuation(response.content)], token))
attempts.append((messages, token))
```